**Code review: is the `display` key redundant?**

*A teammate's streaming request to `claude-opus-5-6` includes the line below. I want to trim it to just the type. Same behavior, right?*

```python
thinking={"type": "adaptive", "display": "summarized"}
```

No, the two keys control separate things in the Claude Messages API. `"type": "adaptive"` selects adaptive thinking, the mode in which Claude decides whether to think. `"display": "summarized"` asks for a summary of that reasoning to be returned, carried in `thinking_delta` events.

Many models leave the summary out unless asked. On Claude 4.7 and later models and on Claude Mythos Preview, the default display setting is `"omitted"`, which sends no thinking text. Keep both keys if your application shows or records the summary.